**Q: I'm new to this and building a cost spreadsheet. I have $4 input and $20 output per million tokens for Claude Opus 5.5, but I hear bulk jobs and reused prompts are billed differently. Where do I look those up?**

Go to the Claude Platform Pricing page at https://platform.claude.com/docs/en/about-claude/pricing. It holds the full price list, including batch discounts (your bulk jobs) and prompt caching rates (your reused prompts).

For Claude Opus 5.5, the Batch API takes 50% off input and output. Per million tokens, a 5m cache write costs $5, a 1h cache write costs $8, and a cache read costs $0.20, which is 5% of the base input price. Cache read pricing differs by model, so look it up on the Pricing page for each model in your spreadsheet instead of copying one figure down the column.